Tool calls by a Claude Managed Agents agent can pause and wait for approval when its toolset uses the `auto` permission policy, and the application's event loop answers them. Setting that policy in PHP nests three beta objects. The toolset, `BetaManagedAgentsAgentToolset20260401Params`, is outermost. Its `defaultConfig:` holds a `BetaManagedAgentsAgentToolsetDefaultConfigParams`, and that object's `permissionPolicy:` holds `BetaManagedAgentsAutoPolicy::with()`, written with empty parentheses. Claude PHP SDK versions earlier than 1.0.0 require `type:` on most `::with()` calls.

```php
use Anthropic\Beta\Agents\BetaManagedAgentsAgentToolset20260401Params;
use Anthropic\Beta\Agents\BetaManagedAgentsAgentToolsetDefaultConfigParams;
use Anthropic\Beta\Agents\BetaManagedAgentsAutoPolicy;

$policy = BetaManagedAgentsAutoPolicy::with();
$defaults = BetaManagedAgentsAgentToolsetDefaultConfigParams::with(permissionPolicy: $policy);
$toolset = BetaManagedAgentsAgentToolset20260401Params::with(defaultConfig: $defaults);
```